**Long coding sessions over a weak field connection**

A developer maintains sensor software from a remote ranger station where the internet link is slow. He uses Claude Code through Claude for Government, and late in a long session each message takes a while to send. His workaround is to abandon the chat and start fresh.

Release 2026.12.16.1 improved sending large chats on slow connections. The improvement needs Claude Code 2.1.340 or later, so his first step is to check his version and update if it is older.

There is an exception that he should rule out. The improvement doesn't apply where Claude Code is set up to use a web proxy or custom certificates. If his laptop's Claude Code is configured with either one, updating to 2.1.340 won't bring this change, and his IT staff can tell him which setup he has.